**`predefined_agents` after the listed agent gets a new version**

`predefined_agents` lists keep their old targets when a listed agent is updated in Claude Managed Agents (beta). The list sits under `subagents` or `workflows` in a `multiagent` block and names the agents that receive delegated work. A new version of one of those agents is used only after the listing agent, meaning the owner of the list, is itself updated so that the list references that version. References that omit `version` get no exemption: each is set to whichever version was latest at that moment and ignores versions created later.